If you have no plan to export the server log from self-hosted Claude Managed Agents, remove the log export variable when you move from 0.18.0 to 0.20.0. The older release pays no attention to it, but 0.20.0 reads it and won't start when it holds an unsupported value. Only three values are safe for startup: `otlp`, `console`, and `none`. The variable to look for and unset is `OTEL_LOGS_EXPORTER`.